A program lead reads a risk described only by its category name and still cannot tell her team what might actually fail. The report style guide used by the clinical-trial-forecast skill, in Anthropic's anthropics/life-sciences repository, has a test for every risk: can the reader say in one sentence what would go wrong in the trial? The issue must be stated the way it bites, not as an abstract category. The guide's sentence rules point the same way. Each sentence holds one idea and uses the active voice with a named actor, as in "the sponsor registered" or "we estimate". Verbs replace nominalisations, which are actions turned into nouns. Filler adverbs such as "notably", "critically" and "importantly" are banned, and so are rhetorical questions.